`RemoteTrigger` is the Claude Code tool behind the `/schedule` command. It creates, updates, runs, and lists cloud scheduled tasks on claude.ai, which were formerly called routines. On Claude Code v2.1.317 or later, creating, changing, or running a task needs permission. The tool requires a Pro, Max, Ultra, Team, or Enterprise plan, and organization policies can remove it. It isn't available on Amazon Bedrock, Claude Platform on AWS, Google Cloud's Agent Platform, or Microsoft Foundry.